**Our Claude Code Review dashboard has a "Code Review feedback" section. I assumed that was developers rating the reviews. Is that what the number means?**

No. On the analytics dashboard at claude.ai/analytics/code-review, **Code Review feedback** is a count of review comments that were auto-resolved because a developer addressed the issue. When Code Review, the Claude Code feature that reviews pull requests, comments on a problem, and the comment is then auto-resolved because someone dealt with that problem, it adds to this number.

For related figures, the **Repository breakdown** section on the same page lists comments resolved for each repository, and **Code Review findings** shows a daily count of findings by severity level from reviews Claude posted in the selected time range.